At a regional bank, the workplace tools team is asked which Claude add-ons staff are using internally. A developer can name the ones the company published, but has no view of those that employees built for themselves.

The Plugins API answers this in one listing. `GET /v1/organizations/plugins` returns the plugins held in the organization's marketplaces together with those in members' personal marketplaces. Results are ordered by `created_at` descending, so the most recently created plugins appear first. Each plugin object has an `owner` field, which reads `{"type": "organization"}` or identifies the member who owns it.

The request needs an Enterprise Admin API key with the `read:plugins` scope. Only Claude Enterprise organizations can use the Plugins API. Claude Platform (Claude Console) organizations and organizations with HIPAA readiness enabled do not have it.